Cleaning up before a redesign, a developer at a tide-forecast service for anglers plans to destroy the old report-writing agent and keep the schedule that publishes each morning's summary.

The order of steps matters. In the Anthropic Terraform provider, `terraform destroy` archives two Claude Managed Agents resource types permanently instead of deleting them. Destroying an `anthropic_beta_agent` archives the agent and its deployments with it. Destroying an `anthropic_beta_deployment` archives the deployment, which ends its schedule. Both types call a beta API.

Removing the old agent first would therefore archive the morning deployment for good. To keep it, he moves the deployment to a new agent, and only afterward destroys the old one.

Some resources have deletion protection, which is on by default. While it's on, `terraform destroy` stops with an error instead of archiving anything for that resource.